Context isolation means giving a subtask to a subagent that works in its own context, separate from the main agent's. Anthropic's article "Building multi-agent systems: When and how to use them" (January 23, 2026) says it is most effective in three circumstances. One is when subtasks generate high context volume (more than 1000 tokens) but most of it is irrelevant to the main task. Another is when the subtask is well-defined, with clear criteria for what information to extract. The last is lookup or retrieval operations that require filtering before use.